Ten sandbox containers in the `docker ps --filter label=cma-server.sandbox` listing mean that every worker of the self-hosted Claude Managed Agents Compose stack is occupied. A pending tool call completes once a worker picks up its session, so unused sessions have to give theirs up. Leave the chat with Ctrl+C, release the workers, and afterwards rejoin the waiting session with `ant beta:sessions connect "$SESSION_ID"`, where `SESSION_ID` is that session's ID. The releasing step is this `ant` CLI command, run once per unused session:

```bash
ant beta:sessions archive --session-id <session-id>
```